**Q: This is my first Zoom Meeting SDK app on Windows. In what order should things happen in `main()`?**

The example `main()` in the partner-built Zoom plugin's Windows Meeting SDK skill begins with `CoInitialize(NULL)` to initialize COM. Next it loads its config, initializes the SDK and authenticates it with a JWT. It then runs the Windows message loop, which lets SDK callbacks fire, until `g_exit` is set. At the end it cleans up the SDK and calls `CoUninitialize()`.

```cpp
int main() {
    CoInitialize(NULL);

    LoadConfig();
    InitMeetingSDK();
    AuthenticateSDK(sdk_jwt);

    MSG msg;
    while (!g_exit) {
        while (PeekMessage(&msg, NULL, 0, 0, PM_REMOVE)) {
            if (msg.message == WM_QUIT) {
                g_exit = true;
                break;
            }
            TranslateMessage(&msg);
            DispatchMessage(&msg);
        }
        std::this_thread::sleep_for(std::chrono::milliseconds(100));
    }

    CleanSDK();
    CoUninitialize();
    return 0;
}
```